# Onboarding Briefing: The Four Latest Claude Models for New Engineers

New engineers building on the Claude API will meet four model names most often. All belong to Claude, the family of large language models that Anthropic develops. Text and image input, text output, multilingual capabilities and tool use are common to every current model.

| Model | Claude API ID | Intended work | Retirement not sooner than |
| :-- | :-- | :-- | :-- |
| Claude Opus 5.6 | `claude-opus-5-6` | Long-running agentic coding and knowledge work | December 21, 2027 |
| Claude Fable 5.2 | `claude-fable-5-2` | Demanding reasoning and long-horizon agentic work | November 9, 2027 |
| Claude Sonnet 5.6 | `claude-sonnet-5-6` | Best combination of speed and intelligence | December 21, 2027 |
| Claude Haiku 5.5 | `claude-haiku-5-5` | High-volume, latency-sensitive tasks such as classification, extraction and routing | October 7, 2027 |

**When unsure, begin with Claude Opus 5.6.** It is the recommended first choice for most workloads. Claude Fable 5.2 suits the hardest reasoning and long-horizon agent work, and it is also the next step when evals on Claude Opus 5.6 at higher effort still miss the target.

**One check comes before either choice.** Organizations that use zero data retention should review the data retention requirements before selecting Claude Opus 5.6 or Claude Fable 5.2.

**The IDs carry over to most platforms.** Microsoft Foundry, Claude Platform on AWS and Claude Models on Google Cloud, whether Google managed or Anthropic managed, list these same four IDs. Amazon Bedrock has IDs of its own.

**The retirement dates have a scope.** They are Anthropic's commitment for platforms that it operates, and partner-operated platforms set dates independently.